**Pull request: report thinking-block mismatches on our Claude Fable 5.1 traffic**

*Change.* Our Messages API requests now send one extra beta header. The body is untouched, and `thinking.block_binding.prefix_mismatch_behavior` stays unset.

```http
POST /v1/messages
anthropic-beta: thinking-binding-controls-2026-08-01
```

*Why.* Claude Fable 5.1 has preserved thinking: a replayed `thinking` block is checked against the system prompt, tools and earlier messages that produced it (the prefix check). Our dashboards show nothing about this check today, and that silence proves nothing. A response to a request without the header has no `input_transformations` field at all, so any drop goes unreported.

*What we gain.* With the header, every response from a thinking-capable model carries `input_transformations` at the top level of the body, as a sibling of `usage`. This array is the API's contract for reporting blocks that were dropped or that failed. An empty array, `[]`, is a positive statement that no block was dropped and none failed.

*What reviewers should expect.* Because the field is unset, a Claude Fable 5.1 request can fail the prefix check and still get no error. The block is then listed as `thinking_mismatch_allowed`, which means that it reached the model unchanged and we paid for it. The header alone does not turn enforcement on or alter what the model receives.

*Reading the counts.* A single edit to an early turn produces one `thinking_mismatch_allowed` entry for each thinking block after it, all with reason `prefix_binding_mismatch`. The new metric therefore counts conversations, not entries.

*Follow-up.* A test slice will set `prefix_mismatch_behavior` explicitly. Requests that set it never receive `thinking_mismatch_allowed`, so that slice needs a separate metric.